# Google Compute Engine on the Claude Marketplace

Google Compute Engine is one of the plugins in the Claude marketplace, found at claude.com/marketplace/plugins/google-compute-engine. The listing describes it as an "MCP server for Google Compute Engine" and carries an "Add to Claude" link. MCP stands for Model Context Protocol, and an MCP server offers a set of named tools that Claude can call once the server has been added.

The listing sums up the plugin's purpose in one sentence: it "Enables you to agentically manage your cloud compute infrastructure spanning deployment and operations." Twenty-four tool names follow that sentence. The listing gives names only, so what each tool does has to be read from its name.

## Acting on an instance

An instance is a single virtual machine. Five tools follow it through its lifecycle: `create_instance`, `start_instance`, `stop_instance`, `reset_instance` and `delete_instance`. A sixth, `set_instance_machine_type`, is named for setting the machine type of an instance.

## Looking at an instance

Three more tools are named for inspection rather than change. `list_instances` enumerates instances, `get_instance_basic_info` retrieves basic information about one of them, and `list_instance_attached_disks` lists the disks attached to an instance.

Together these nine names cover the individual instance: six act on it and three report on it. The other fifteen tools in the listing deal with related resources such as groups, templates, disks and reservations.